An ID that starts with `sesrsc_`, such as `"sesrsc_01ABC..."`, identifies a resource attached to a Claude Managed Agents session, and it differs from the ID of the uploaded file behind it. Detaching uses that resource ID as the first argument and supplies the session by keyword. Attaching and listing put the session ID first instead. The method with the resource-first order in the Ruby SDK's beta API is `client.beta.sessions.resources.delete`.

```ruby
# resource.id first, not file.id and not session.id
client.beta.sessions.resources.delete(resource.id, session_id: session.id)
```